# Troubleshooting: unexpected messages after updating Claude Code

Several Claude Code releases from August 2026 replaced silent behavior with explicit reports. Check your version with `claude --version` and compare it with the entries below.

**A mistyped slash command no longer runs anything.**
Cause: 2.1.236 (August 19, 2026) changed what Enter does on a slash-command typo, or on a command that isn't available in the current session. Claude Code reports the problem where it used to run the closest fuzzy match.
Fix: retype the command. Prefixes and aliases of real commands continue to run.

**The context-limit error mentions auto-compact.**
Cause: since 2.1.235 (August 18, 2026), this error states when auto-compact is switched off.
Fix: follow the pointer in the message and re-enable auto-compact in `/config`.

**`SendMessage` refuses to deliver to another session.**
Cause: `SendMessage`, which passes messages between Claude Code sessions, gained two up-front refusals. Version 2.1.235 started rejecting messages too large for cross-session delivery, which were previously dropped with no notice. Version 2.1.236 started rejecting further messages when a rapid burst would overflow what the target session's inbox accepts, a case in which dropped messages had been reported as sent.
Fix: make an oversized message shorter, or send fewer messages in quick succession.

**`/usage` shows a row at 0%.**
Cause: 2.1.236 began displaying the usage-credits spend row to Team and Enterprise members, and it shows a capped row at 0% before any spending has occurred.
Fix: none is needed, since the row means nothing has been spent yet.